**GKE versions earlier than 1.36.3-gke.1767000: hold, then move**

GKE (Google Kubernetes Engine) before 1.36.3-gke.1767000 serves the Agent Sandbox add-on's `v1alpha1` API. A self-hosted Claude Managed Agents install on such a cluster migrates in two stages: first hold automatic upgrades with a maintenance exclusion, then move the sandboxes to `v1beta1`. The exclusion depends on the version. On 1.35, configure `no_minor_upgrades`. On a 1.36 patch below 1.36.3-gke.1767000, configure `no_upgrades`, whose length GKE limits. Whichever applies, complete the move before the exclusion ends.